Session thread endpoints in Claude Managed Agents (beta), such as the thread stream at `GET /v1/sessions/{session_id}/threads/{thread_id}/stream`, are beta-gated. For a request that carries no managed-agents beta header at all, these endpoints do not exist, and the response is a 404. A session thread is one thread of a multiagent session, with its own event stream. The header value that Managed Agents requires is `managed-agents-2026-04-01`.